Zoom Rivet, as described by the rivet-sdk skill in the partner-built Zoom plugin of the anthropics/knowledge-work-plugins repository, wraps three concerns into one module client. The first is auth and token orchestration. The second is a webhook receiver together with event dispatch. The third is a set of typed wrappers for REST API endpoints. Each Rivet module client therefore covers authentication, incoming events and outgoing API calls.